The owner of a dog-grooming salon hates intake forms and tends to give one-word answers when handed a numbered list. The smb-onboard skill in Anthropic's Small Business plugin is written with that reaction in mind. Its interview has five questions: what kind of business the owner runs, how many employees there are, the top headaches, the tools in use, and how often the owner wants check-ins.

The skill tells Claude to ask one question, receive the full answer, and only then ask the next. Its reasoning is that five questions presented together feel like a form rather than a conversation, so owners skim-answer or drop off. Conversational pacing, by the skill's account, produces richer answers and higher completion. For the groomer, the question about staff size would wait until she has finished describing her salon.